# Code review: a helper script around the mcpdo daemon

A teammate proposed this script for a shared machine that runs MCP Inspector v2. It touches the directory used by `mcpdod`, the background daemon that holds connections open for `mcpdo`.

```bash
DIR=~/.mcp-inspector
chmod 755 "$DIR"                      # let other accounts use my daemon
cp "$DIR/mcpdod.token" ./saved.token  # reuse on later days
test -S "$DIR/mcpdod.sock" || echo "daemon is down"
# secrets are safe: the daemon has its own store
```

**The `chmod` line.** Please remove it. The daemon directory is `0700` by design, and on Unix an existing directory is tightened back to that mode. The socket, lock, token and log inside it are each `0600`, so loosening the directory does not make them usable by other accounts.

**The `cp` line.** `mcpdod.token` is the bearer token for IPC between `mcpdo` commands and the daemon. It is written when the daemon starts and deleted on a clean shutdown, and a fresh daemon started after a crash writes a new one. The copy also moves a credential out of the protected directory.

**The `test -S` line.** `mcpdod.sock` is the daemon's IPC socket, and it exists only on macOS and Linux. On Windows the endpoint is a named pipe, so this check can never pass. A crash also leaves a stale socket behind. `pgrep mcpdod` looks for the process itself.

**The final comment.** It is wrong. The daemon saves OAuth state and secrets through the same `oauth.json` and secret store as every other Inspector client, under the same rules. A file-based store is plaintext unless you supply a key.